**Q: Our team does some very structured data pulls and some exploratory digging. I assumed we'd have to choose between S&P Global's Adaptive Retrieval and Deterministic Retrieval. Is it one or the other?**

You don't have to choose. The Claude marketplace listing for the S&P Global - Adaptive Retrieval plugin says it can be used alongside S&P Global - Deterministic Retrieval by teams that need both structured and flexible data access. Adaptive Retrieval is the flexible option: it is designed for open-ended, complex workflows where the data path isn't predefined, and it routes a natural language query across S&P Global data sources. A team like yours, with both structured and exploratory needs, is the case the listing describes for using the two together.